`query()` in the Python Claude Agent SDK is stateless, which makes it the wrong choice for three kinds of work: multi-turn investigations that build on previous findings, iterative refinement of research based on initial results, and complex analysis that requires sustained context. For example, after a call with "What are the top AI startups?", a second call asking "How are they funded?" has no context about which startups are meant.